# Troubleshooting: "sent no response or progress for 300s" in Claude Code

**Symptom.** Claude calls a slow MCP tool from Claude Code and gets back an error like this one, with no result:

```plaintext
MCP server "rooms" tool "install_on_tablets" sent no response or progress for 300s; aborting.
```

The message names the server and the tool. The value `300s` is 300 seconds, or five minutes.

**Cause.** Claude Code waits for an MCP tool to respond, but not forever. The tool was silent for the full length of Claude Code's idle timeout, its built-in time limit for MCP tools, so the call timed out.

**Check the connection type.** By default, a server that Claude Code reaches at a URL over HTTP gets five minutes, which matches the `300s` above. A server running on your own computer over stdio gets 30 minutes. A tool that is silent for 12 minutes therefore fits inside the stdio default and exceeds the HTTP default.

**Fix.** Have the tool send progress updates until its work is complete. These updates, whose formal name is progress notifications, are brief messages stating how far the tool has come. With the MCP Python SDK, change three things in the tool's code:

1. Define the function with `async def` in place of `def`.
2. Add `from mcp.server.mcpserver import Context` and give the function a `ctx: Context` parameter.
3. Run `await ctx.report_progress(...)` whenever a part of the work finishes, passing a number that grows each time.

**If the timeout happens in the Claude app.** The fix above is not enough there. On the web and desktop, the Claude app limits a remote MCP server's tool call to four minutes in total, so long work must be split into several tool calls.